**Our page hosts a Zoom Meeting SDK Web client next to a payment gateway and some embedded videos. Can we get SharedArrayBuffer and still keep those embeds?**

Document-Isolation-Policy allows that, within a browser limit. The Meeting SDK Web reference in the partner-built Zoom plugin (Anthropic's knowledge-work-plugins repository) lists it as a way to enable SharedArrayBuffer, JavaScript's shared-memory API, that allows embedding third-party iframes, videos and payment gateways. Send one of these two headers:

```
Document-Isolation-Policy: isolate-and-require-corp
# OR
Document-Isolation-Policy: isolate-and-credentialless
```

The limit is that this method works only on Chrome/Edge 137+, on desktop.